**Brand-new EFS bucket on S3. Which setup file, which region? Short version, please.**

File: only the one that the Claude Console's **Connect storage** dialog gives you, which creates seven IAM roles. Region: the one you entered in that dialog, for every resource, even when the file's header names a different region.

These rules apply to Enterprise Frontier Safeguards (EFS, in beta) customer-owned storage on Amazon S3. If you have already run an earlier file that creates roles with fixed names, look up the entry "Test setup says that Anthropic could not assume the verify role" in the troubleshooting guide for customer-owned storage.